**Briefing: what the oncall-kit Interview phase will ask**

Phase 2 of the oncall-setup skill in Anthropic's oncall-kit repository is called Interview, and it takes about 15 minutes of questions. Its goal is to fill the policy blanks that cannot be mined from incident history. The skill has Claude ask only eight blocks, one at a time, offering mined suggestions where it has them:

1. Paging criteria
2. Severity norms
3. Escalation owners
4. Deploy windows
5. Escalation timeout and fallback alerting
6. Alert-rule format and install mode
7. The read-only guarantee (a statement, not a question)
8. Lifecycle windows and standing reports

For paging criteria, be ready to give three things for each metric worth paging on: a threshold, a sustain window, and exemptions such as deploy windows or known-noisy periods. Claude suggests values from alert history, but under the kit's rule 15 the human sets the number.

For escalation owners, bring real group handles, since the routing tree points to groups and not to individuals. Every routing conflict flagged in Phase 1, where code ownership and the actual responders disagreed, gets resolved here. If Phase 1 flagged a bus-factor finding, meaning one person handled most incidents across classes, Claude raises it as a resilience question and the team decides whether the tree should distribute load differently than history did.

The last block includes the weather report, a standing status report that is opt-in. Skipping it is the default, and status then stays on-demand. Opting in adds three things to `ONCALL.md`: the cadence targets, the report-page binding and the mood tier-boundary table, which maps two base signals through human-set boundaries to sunny, partly_cloudy, overcast or stormy. The weather skill refuses to run without that table.